**Why did my agent's bash call stop and wait for me?**

New to Claude Managed Agents. What makes a tool call pause, and how do I spot one?

**Answer:** Two situations cause it in Claude Managed Agents (beta). Either the tool's permission policy is `always_ask`, so every call waits for approval, or the policy is `auto` and the server reached no determination about this call. In both cases the call evaluates to `ask`. The session emits an `agent.tool_use`, `agent.mcp_tool_use`, or `agent.custom_tool_use` event with `evaluated_permission` set to `"ask"`. A paused `bash` call under `always_ask` looks like this:

```json
{
  "type": "agent.tool_use",
  "id": "sevt_01def...",
  "name": "bash",
  "input": {
    "command": "pip install -r requirements.txt"
  },
  "evaluated_permission": "ask",
  "evaluation": {
    "type": "always_ask"
  },
  "processed_at": "2026-03-25T14:01:45Z"
}
```

Read `evaluation.type` to see which policy caused the pause.